**Q: Our engineers run Code sessions over SSH from Claude Desktop on third-party. I need to remove those transcripts. Where do they end up, the server or the laptop?**

Both. For SSH remote sessions in Claude Desktop on third-party (3P), the remote host keeps transcripts in `~/.claude/projects/` and attached files in `~/.claude/uploads/`, both inside the SSH user's home directory. Claude Desktop also copies those transcripts back to the device, into folders under `~/.claude/projects/` whose names begin with `ssh-`. To remove the transcripts, delete them on the remote host and delete the `ssh-` folders on the device. Avoid deleting all of the local `~/.claude/projects/` unless you mean to, because Claude Code in the terminal and standard Claude Desktop keep their transcripts there too.